# Design note: whose identity does the agent act under?

**Question.** When a team brings in an AI agent, does it act as one of the team's members or as itself?

**Background.** In the Claude Academy course *Building Effective Human-Agent Teams*, identity is one key distinction between a single-player agent and a multiplayer agent.

**Option A: single-player agent.** This agent is an extension of you. Your credentials are its credentials, and your knowledge is its knowledge. Its reach is therefore defined by the individual it serves.

**Option B: multiplayer agent.** This agent operates as itself and is not any one user's extension.

**What follows from option B.** Since the agent has an identity of its own, two decisions belong to the team as a group:

- what the agent has access to
- which tools the agent can use

Under option A, the credentials simply come from the user. Under option B, teammates can sit down together and settle the agent's access and its toolset.

**Staying up to date.** Access is only part of the design. A multiplayer agent is kept current by the context the team shares. One of the course's reflection questions bears on this: which recent decision was made out loud and never written down? A team adopting option B can ask that question alongside its discussion of access and tools.